Some of the second-opinion notes in Ingrid's incident-triage bot end mid-thought. She has been guessing which ones were cut short by checking for a final full stop.

The advisor tool (`advisor_20260301`) in the beta Messages API reports this directly. Its optional `max_tokens` field caps the advisor's thinking plus text per call. When the advisor hits that cap, the returned block, either `advisor_result` or `advisor_redacted_result`, carries `stop_reason='max_tokens'`. Ingrid can check that value on the block and drop her punctuation test.

The worker model, the one that receives the advice, is informed as well, because a truncation note is appended to the advice text it sees. In redacted mode the note sits inside the encrypted blob, so her code should rely on the block's `stop_reason`. If truncation is frequent, she can raise the tool's `max_tokens`.